Up to 2 business days can separate a view of your data by Anthropic personnel from the arrival of its record, so very recent access on Claude Platform may not be visible yet. An empty result in the Compliance API Activity Feed also speaks only for data within Access Transparency's coverage, which isn't all of an organization's data. Both limits apply when you find no `anthropic_access` events.